Anthropic's suggested Day-1 Claude checklist for new hires has four items. The new hire installs the Claude desktop app, if their work needs files and applications on their computer or if the organization requires it. They authenticate 3 connectors, the links that give Claude access to tools such as Slack and Google Drive. They install the department plugin, a package of skills and connectors, and then they run that plugin's flagship skill.